**Q: I put top-level `cache_control` on my message thread requests, but the first few short turns aren't being cached. Does each small follow-up request need to be long enough by itself?**

The length that matters is that of the whole conversation. On a message thread (a Messages API beta, `message-threads-2026-08-12`, where continue requests carry only the new messages), nothing is cached until the full conversation, together with `system` and `tools`, reaches the minimum cacheable length.

A short conversation can therefore go uncached for its early turns even though the setup is correct. Your `system` and `tools` from the create request count toward that length, although continue requests leave them out. Keep sending the top-level `cache_control` on every request, because it is a fixed field of the thread.